**I'm building a tutoring tool on the Claude API and want students to read how Claude worked through a problem. Are thinking titles the right pick?**

No. A thinking title is a short status line about what Claude is doing, not the reasoning. To let students see the reasoning, show a summary of the thinking.

The choice breaks down like this:

- **Thinking titles** suit streamed responses where users would otherwise wait with no text, and a status line is all you want. They are in beta on the Messages API and need the `thinking-display-titles-2026-12-01` beta.
- **A summary of the thinking** suits showing the reasoning, as in your tutoring case.
- **Progress updates** suit showing only the notes between tool calls.